`monta-charging-operations` is a skill included in the Monta plugin for Claude. It supplies step-by-step workflows for EV charging operators who use Monta. Among the situations it is meant for are investigating a charge that failed, got stuck or delivered zero kWh (kilowatt-hours of energy), and checking why a charger is offline or in error.